Asked to sign off on rewriting her company's billing software, a quality assurance lead had one question: how would anyone know the new version behaved the same as the old one? Anthropic's Code Modernization Playbook puts her concern at the very start. It advises organizations beginning to modernize to first assess their testing and validation capabilities. The reason is functional equivalence, meaning that the modernized code does what the legacy system did. An organization with comprehensive unit tests or evaluation suites can use them to validate that equivalence. For her, the first task is therefore to take stock of which tests already exist. The playbook gives teams without tests a separate route: identify critical modules and build test suites with domain experts and AI assistance before attempting migration.